**Keyboard shortcut prompting in computer use**

Keyboard shortcut prompting is the suggested remedy for controls that resist the mouse in Claude API computer use, the tool that lets Claude operate a desktop. Dropdowns and scrollbars are two examples of elements that a supported model such as Claude Opus 5.5 might find tricky to manipulate through mouse movements. If you see this in your runs, add an instruction such as "Use keyboard shortcuts for dropdown menus." In `computer_toolset_20260801`, keys and key combinations are pressed with the `key` member.